Changing where generation stops, or tagging one turn differently, does not require a new message thread on the Claude Messages API. In this beta feature the server briefly stores the conversation, and fields fall into create-only ones like `system`, fixed ones like `output_config`, and the rest. Whatever belongs to the rest can vary from one request to the next, although `fallbacks` is handled as an edge case of its own. The named examples of such per-turn fields are `stop_sequences`, `metadata`, `max_tokens`, `service_tier` and `stream`.